# Decision record: SDK language for a service that runs session tools

**Status:** accepted

**Context.** Our new inventory assistant uses Managed Agents through Claude Platform on AWS. One small service has two jobs. It sends events to the agent's session, and it runs our stock-lookup tools with the Anthropic SDK's session tool runner, the component that runs tools for a session. We want OpenTelemetry spans from the SDK for both jobs. Our engineers are comfortable in C# and in Go.

**Points that did not affect the choice.**

- *Platform.* Claude Platform on AWS matches the Claude API in its support for SDK tracing: the Messages API and Managed Agents are both available, on all models. Claude Models on Google Cloud (Anthropic managed) has that same support, which matters if we add a second cloud.
- *Model.* SDK tracing is available on every Claude model. Whether the assistant runs on `claude-sonnet-5-6` or `claude-opus-5-6`, model choice does not restrict SDK tracing for an API that the platform lists.
- *Event requests.* The SDK traces the requests that our code sends, and events sent to a session are among them. No subset of languages is named for this.

**The point that settled it.** Tool spans from the session tool runner are tied to language. The SDKs that trace each tool their session tool runner runs are Python, TypeScript, and Go. C# is not one of the three.

**Decision.** We will write the service in Go.

**Consequences.** Traces will hold a span for each event request and a span for each stock-lookup run. When one of our tools creates its own spans, it must start them from the `ctx` that the tool runner passes in, so that they nest under the tool span.